Turning off thinking in the Claude Messages API, so that Claude answers without reasoning first, suits two situations. In the first, a developer has already run a short task at `low` effort and measured that it is still too slow. In the second, the code was built and tested with no thinking, and thinking stays off until that code can be tested again. A general wish for faster or cheaper responses is better met by lowering effort.